**Q: I learned that an MCP subscription never returns a result, so my server just closes the stream when it's done. Anything wrong with that?**

That understanding is out of date. SEP-2575 ("Make MCP Stateless") did state that a subscription has no natural completion result, but the Model Context Protocol specification changed after the SEP became Final. PR #2953 defined a result for the `subscriptions/listen` RPC that covers server-initiated graceful closure, replacing the earlier statement. Servers SHOULD send this result before closing the stream. So when your server decides to end a subscription gracefully, the recommended order is to send the `subscriptions/listen` result first and close the stream afterward. Look to the current MCP specification for the authoritative requirements on that result.